The finance lead at a news-summarizing service asks a developer what moving from Claude Fable 5.1 to Claude Fable 5.2 does to the monthly bill. The service uses 100 million input tokens and 10 million output tokens a month, plus 200 million tokens read from the prompt cache.

Claude Fable 5.2 and Claude Mythos 5.2 cost $8 USD per million input tokens and $40 USD per million output tokens, with prompt cache reads at $0.20 USD per million tokens. On Claude Fable 5.1 and Claude Mythos 5.1, the matching prices are $10, $50, and $0.25 USD.

At the same token counts, input falls from $1,000 to $800, output from $500 to $400, and cache reads from $50 to $40. Those three lines total $1,240 on Claude Fable 5.2, against $1,550 on Claude Fable 5.1.